# Decision Guide: Signing a PDF with the PDF Viewer Plugin

The `/pdf-viewer:sign` command in Anthropic's PDF Viewer plugin places a picture of a signature or initials on a document. Four questions settle whether and how to use it.

**Is a legally binding e-signature required?** If so, the command's own disclaimer says to use a dedicated signing service. The command only puts a signature image on the page, and that image is neither a certified nor a cryptographic digital signature. If a visual signature is what is wanted, continue.

**Does the PDF have a signature field?** A document with such a field already supplies the position, and Claude is instructed to use the field's coordinates. For a document without one, Claude is instructed to ask the user which page and where on that page, with "bottom-right of page 3" as a sample answer. A verbal answer then has to become coordinates. The origin is the top-left of the page, and a bottom-right signature on US Letter typically lands around `x: 400, y: 700`.

**Is it one signature, or initials on every page?** One signature needs one annotation of type `image`. Initials throughout the document need one `image` annotation for each page, and the command has Claude send them all together in a single call to `add_annotations`, the action that adds annotations to the PDF.

**Are there form fields to complete as well?** The command's tips suggest pairing it with `/pdf-viewer:fill-form`, the plugin's command for filling form fields interactively, when a whole form workflow is the goal.